Customers, counterparties and the press are not meant to see quotations from a trademark triage memo, because the memo is internal research. Whether it is privileged depends on the work-product header at the top, and it counts as privileged only if that header applies. These terms govern the outputs of `/ip-legal:clearance`, the first-pass trademark clearance skill in the ip-legal plugin of Anthropic's claude-for-legal repository.